The nightly report script of a car-wash franchise is meant to print when its Claude agent was last changed and when an older one was retired. The developer wrote it as if those values were ready-made strings and dropped them straight into the output line.

They are not strings. In the PHP SDK for Claude Managed Agents (the `beta` namespace), `updatedAt` on an agent version and `archivedAt` on an archived agent are date-time objects. To print one, call `->format()` on it, for example with `DateTimeInterface::ATOM`:

```php
foreach ($client->beta->agents->versions->list($agent->id)->pagingEachItem() as $version) {
    echo $version->updatedAt->format(DateTimeInterface::ATOM), "\n";
}

$archived = $client->beta->agents->archive($oldAgent->id);
echo $archived->archivedAt->format(DateTimeInterface::ATOM), "\n";
```

Here `$oldAgent` is the agent being retired; the second call archives it and returns the timestamp.